Simple fillable forms call for speed, while those with complex layouts or unique design elements call for more effort from Claude. For interactive PDF form work, whether building new forms or converting static ones, begin with the default model, then turn effort down for quicker replies on the simple cases and up for the demanding ones. The control is the effort level, found in the model menu beside the send button.